**I have an afternoon blocked out to find the ideal thinking token budget for our Claude API agent. We just switched to adaptive thinking. Where should I start the sweep?**

You can cancel the sweep, because adaptive thinking has no token budget to tune. The setting in the request is this:

```json
{
  "thinking": {"type": "adaptive"}
}
```

On a model that supports it, Claude determines the thinking depth for each request, so that decision moves from you to Claude. Adaptive thinking is the right choice when you want Claude to control when and how much it thinks.

If your real aim is to shift the balance between thoroughness and token use, experiment with the effort parameter, `output_config: {effort: ...}`. `medium` is often a favorable balance.